To keep its database tidy, a property-maintenance dispatcher saves only the readable text from Claude's streamed replies and drops everything else. The app hides the model's reasoning from tenants, so the developer figures that the reasoning blocks hold nothing worth storing.

One piece does need saving. In a streamed Claude Messages API response, the last delta of a `thinking` block is a `signature_delta`, and its `signature` must be kept with that block. This holds for both values of the thinking `display` setting: `"summarized"`, which streams a summary, and `"omitted"`, which streams empty `thinking` strings. A block with no visible text therefore still ends with a signature.

The dispatcher should handle `signature_delta` alongside `thinking_delta` and store the `signature` with its block. This matters on the next request, since during tool use the `thinking` and `tool_use` blocks must go back in the `assistant` message as they came.